**What object does `client.beta().environments().create(...)` expect in the Anthropic Java SDK? I was going to pass it a name string.**

For Claude Managed Agents, the method is given an `EnvironmentCreateParams`, and the name is one field on its builder. The other field to set is `.config(...)`, which receives a `BetaCloudConfigParams` describing the cloud environment:

```java
var environment = client.beta().environments().create(EnvironmentCreateParams.builder()
    .name("my-dev-env")
    .config(BetaCloudConfigParams.builder()
        .networking(BetaLimitedNetworkParams.builder()
            .allowPackageManagers(true)
            .allowMcpServers(true)
            .build())
        .build())
    .build());
```

All three classes are in `com.anthropic.models.beta.environments`. Creating an environment in code suits cases where you must provision programmatically; the recommended route is a version-controlled definition synced with the `ant apply` CLI command.